"Who spent the most over these dates?" and "What ceiling does that person have?" are answered by two different APIs in a Claude Enterprise organization. Ask them in that order. Spend over a date range, grouped per member, narrows the organization to a short list of people, and it comes from the cost endpoint of the Usage and Cost Analytics API. The cap in force for each person on the list is then read through the Spend Limits API, which only Claude Enterprise organizations can use, at `GET /v1/organizations/spend_limits/effective`.